**Plugin scripts on a shared server**

Sofia curates the Claude plugins her company's developers use, and some of them include hooks. Developers now want to work with Claude on a shared staging server, and she wants a say in what those hooks do there.

The relevant feature is SSH remote sessions in Claude Desktop on third-party (3P), version 1.40609.0 or later, where the Claude Code engine runs on a host reached over SSH. Administrators can control plugin hooks on the host for these sessions.

Hooks that run on the host run as the SSH user, as commands and local MCP servers there do. They may be able to use credentials that are already on the host, such as an AWS profile, an Azure CLI sign-in, or Google application default credentials. Sofia should review the SSH user's rights on the server, `sudo` rules included.